**Q: I thought Claude Code's backoff on 529 errors was stuck at a 32-second maximum. Is that still so? I'd like two minutes between late retries.**

The 32000 ms figure is only the default. On Claude Code v2.1.296 or later, `CLAUDE_CODE_OVERLOADED_RETRY_MAX_DELAY_MS` sets the ceiling in milliseconds on the backoff between retries of a request rejected with a `529` overloaded error. It goes up to 300000, so later retries keep spreading apart when the API is at capacity. A two-minute ceiling needs v2.1.323 or later, because values above 64000 require that version:

```bash
export CLAUDE_CODE_OVERLOADED_RETRY_MAX_DELAY_MS=120000
```

The setting has no effect when `CLAUDE_CODE_RETRY_WATCHDOG` is `1` or when the rejected request was sent in fast mode.